An online chess club has existing members, and its authentication library offers a switch that merges a new login into any account with a matching email. The developer adding Claude accounts as a login option is tempted to flip it.

With Sign in with Claude (beta), a library should link accounts by email address only if it follows every account-linking rule, including how addresses are compared. A loose match could let one member into another person's account. After looking up accounts by the ID token's `email` claim, ignoring case, compare each returned address with the claim:

1. Lowercase only the letters A to Z in both addresses. Avoid built-in case functions, which might change other letters too.
2. Require the whole addresses to be identical, keeping dots and anything after a `+`.

When the addresses differ, leave that account unchanged. If the library can't meet every rule, the switch stays off.